Why does redeeming a refusal's token on the Messages API take an extra header? The capability hasn't yet become part of the standard API, and Claude Platform opens experimental features and new model capabilities to requests through beta headers. A developer who writes their own retry to a second model therefore sends one, such as `fallback-credit-2026-07-01`, on both the original call and the retry. The beta it unlocks is fallback credit, offered on select models and not available with Managed Agents.